Anthropic's Software License Agreement: Claude Managed Agents Server sets the license for the server software in self-hosted Claude Managed Agents. Self-hosted Managed Agents is the option in which you host both the service and the sandboxes on your own infrastructure, whether a cloud account or an on-premise data center. The text of the agreement is published at https://www.anthropic.com/legal/self-hosted-managed-agents-license.